**Minimum Claude Agent SDK version that still sends `message_stop` when a stream is cut off?**

For the TypeScript Agent SDK it's v0.3.290, and for the Python Agent SDK it's v0.2.164. Those are the releases from which each SDK bundles Claude Code v2.1.290 or later, the Claude Code version where the behavior starts. From then on, with partial message streaming enabled, a stream cut off mid-message still delivers that message's `message_stop` event before the turn ends.

With Claude Code versions before v2.1.290, a cut stream could end the turn without it, which could leave a reply rendered from stream events shown as in progress. Even on the newer versions, `content_block_stop` and `message_delta` can be missing before the `message_stop`.